Someone who runs outreach campaigns in XO Medtech can handle them from an AI assistant, including planning who to reach, writing messages in their own voice, getting through the day's to-do list, passing approved contacts to their CRM, and seeing how a campaign is doing. The Claude marketplace lists a plugin for this purpose, and it carries the name XO Medtech.